Mei knits beanies in five colours and has a photo of each in her Etsy listing. A shopper writes to say that she picked mustard but the picture still showed the grey hat, and she wasn't sure which one she would be buying.

The fix is option-photos, one of the skills in Variations & Personalization for Etsy, a plugin in the Claude marketplace. It links listing photos to variations, the choices such as colour or style that a buyer selects. Once they are linked, the picture changes when the buyer chooses a colour or style.

For Mei, that means tying the mustard photo to the mustard option and doing the same for the other four. The skill is used in two situations: when a seller wants variation photos, and when a seller says the photo does not match the chosen option.